`artifacts` has two documented gaps on messages from the Claude Compliance API's Get chat messages endpoint, so it can't serve as a full inventory of what Claude produced in a Claude Enterprise chat. First, code artifacts, recognizable by the ID prefix `cart_`, are not in the array at all. Second, a report from Claude's Research feature can be missing from it. When that happens, the report's text is found in the message's `content`.